`capabilities.effort.max.supported` is where the Claude Models API states whether a model accepts `effort: max`. The levels `low`, `medium` and `high` have matching entries under `capabilities.effort`, each read through its own `supported` flag. For Claude Opus 4.8 (`claude-opus-4-8`) the `max` flag is `true`. In the Anthropic Python SDK, `capabilities` can be `None`, so it is tested first:

```python
m = client.models.retrieve("claude-opus-4-8")
if caps := m.capabilities:
    print(caps.effort.max.supported)
    print(caps.effort.medium.supported)
```